**How to define the advisor tool with an output cap and prompt caching**

The advisor tool is part of the Claude API's beta Messages endpoint, `POST /v1/messages`. It has its own `model` field, and its advice text is read by what the API calls the worker model.

**1. Set the three required fields.** Use `type: "advisor_20260301"` and `name: "advisor"`, and supply a `model`. Everything else is optional: `allowed_callers`, `cache_control`, `caching`, `defer_loading`, `max_tokens`, `max_uses` and `strict`.

**2. Decide whether to cap the output.** The tool's `max_tokens` limits the advisor's total output on each call, counting thinking and text together. The smallest accepted value is 1024. In this definition, `MODEL_ID` is a placeholder for a real model ID:

```json
{
  "type": "advisor_20260301",
  "name": "advisor",
  "model": "MODEL_ID",
  "max_tokens": 2048
}
```

Setting a cap does more than cut output off. The API also tells the advisor its remaining-token budget, and the advisor shapes its output toward the cap. If you leave `max_tokens` out, the advisor model's default output cap is used and no budget is passed along.

**3. Decide whether to cache the advisor's prompt.** Add the `caching` field, which takes a `BetaCacheControlEphemeral` object. Each advisor call then writes a cache entry at the TTL (time to live) you give, and later calls in the same conversation read the stable prefix from it. Without `caching`, the advisor's prompt is not cached. The similarly typed `cache_control` field is a separate setting, so use `caching` when the advisor's own prompt is the thing to cache.